**Q: I'm scripting a check for broken Claude Code plugin dependencies and would rather not grep the human-readable output. Is there a structured form?**

Use the JSON flag in your shell:

```shell
claude plugin list --json
```

Plugins with problems carry two fields: `errors`, which holds the messages, and `errorDetails`, which gives a `type` for each one. Your script can branch on that `type`.

`dependency-unsatisfied` covers a dependency that isn't installed, including the `@synced` case where a same-named plugin loaded from your claude.ai account doesn't meet a marketplace dependency. It also covers a dependency that's installed but disabled. `dependency-version-unsatisfied` marks an installed dependency whose version is outside the range the plugin declared.